Provisioning, for Claude in Microsoft Foundry, is a sequence whose steps depend on one another. Sign in to the Foundry portal at `https://ai.azure.com/` and create a Foundry resource, or select one you already have; the resource carries security and billing configuration. Write down the resource name, since it appears in your API endpoints. Next, deploy a Claude model within that resource. When the deployment is ready, open its **Details** tab in the new portal and copy the **Target URI**, which is the endpoint URL, and the **Key**, which is the API key.